**How the legal-builder-hub `disable` skill turns a community skill off**

The legal-builder-hub plugin in Anthropic's claude-for-legal GitHub repository finds and installs community legal skills. One of its own skills, `disable`, switches an installed community skill off without removing its files. It is invoked as `/disable` and takes one argument, whose hint is `[skill name]`. Its description lists three uses: quieting a community skill temporarily, stopping the skill's hooks from firing while keeping its config, and re-enabling a skill that was disabled earlier.

The command works by renaming files. The first rename targets the skill's `SKILL.md`, which becomes `SKILL.md.disabled`. The purpose of the change is that Claude no longer discovers the skill as an active one. The skill's files, references, templates and config all stay in place.

A second rename is conditional. Some community skills ship hooks, which are automatic triggers, in `hooks/hooks.json`. When the skill being disabled has hooks there, the command also renames that file to `hooks.json.disabled`, so that no automatic triggers fire for as long as the skill is disabled. A skill that ships no hooks in that file needs only the first rename.

Each rename closes one route by which the skill could act. The `SKILL.md` rename addresses discovery, and the hooks rename addresses automatic triggers. Neither one deletes anything, which is why the command suits a temporary pause or a case where the skill's config has to be preserved.